Building and scaling AI applications that work with images, video, audio or 3D is the stated purpose of one generative media platform in the Claude Marketplace. That platform is fal. Its Marketplace entry carries two labels, "Generative media platform" and "Powered by Claude," and it introduces fal Agent, a Claude-powered creative agent that sits on top of the platform.